**I awaited `client.files.download()` from the Anthropic TypeScript SDK and treated the result as the file's bytes, but it's some kind of object. Where's the content?**

For the Claude Files API, `client.files.download(fileId)` resolves to a response object, and the bytes take a second step. Await `response.arrayBuffer()` to read them:

```typescript
import Anthropic from "@anthropic-ai/sdk";

const client = new Anthropic();

const response = await client.files.download("file_011CNha8iCJcU1wXNR6q4V8w");
const bytes = await response.arrayBuffer();
```

Two awaits are involved: the first gets the response, and the second reads its content. If you want a Node.js `Buffer`, wrap the result with `Buffer.from(bytes)`. This applies to `client.files` in SDK 0.119.0 or later, where the Files API is out of beta and needs no beta header.